Technical competitive analysis might need internal research from Google Drive, competitor repos from GitHub and market data collected through web search. One set of instructions for Claude could direct all three lookups. Anthropic offers this as an illustrative case in its December 2025 article on skills and MCP servers, to show that several Model Context Protocol (MCP) servers, the connections to outside systems, can be coordinated at the same time by just one skill.